Wei clicked an `.html` report in the Code tab, expecting to read its markup. A rendered page appeared, with its scripts already running. He asked his administrator whether that could be stopped.

This is the HTML preview. In third-party (3P) deployments, Claude Desktop v19.56994.1 (2026-12-22) changed HTML files in the Code tab's Files pane to open as a preview, which runs their scripts. Wei can turn this off himself in the pane's menu.

The administrator has two settings, and the choice depends on where the files live. `disableRemotePreviewScripts` keeps the scripts off for SSH and WSL files. `disableNonessentialServices` turns off previews of local files. Since Wei's report sits on an SSH host, `disableRemotePreviewScripts` is the one that covers his case.